**Blocking `*.claude.ai` and `*.anthropic.com`**

The domains `*.claude.ai` and `*.anthropic.com` can be blocked without breaking sign-in or model inference in Claude for Government, because sign-in, configuration, and inference use no hosts under either domain. Automatic updates of the Claude Desktop application do use hosts under these domains, so an agency that blocks them has to distribute updates itself. Blocking `*.claude.ai` also cuts off `downloads.claude.ai`, which standard-installer devices use to download components.